**Q: Okay, I'm all set up in Claude Cowork and staring at it. What makes a good first thing to try?**

Pull something real from your to-do list. A good first task for Claude Cowork has at least one of three traits: it is spread across your tools, it takes several steps, or it needs real work on your computer. For that last kind, use the Claude desktop app. Start a new task, set the working folder by selecting **Work in a folder** in the chat bar, and describe the result you need. A request such as "Write a status summary from last week's Slack and Linear activity" fits, since it draws on more than one tool.